An `echo` marker is how an MCP client of `claude mcp serve` detects that a background command has ended. Append an `echo` of a fixed string to the call's `command` value:

```bash
npm test; echo DONE
```

Once that string appears in the output file named by `backgroundOutputPath` (Claude Code v2.1.295 or later), the command is finished. The marker is needed because Claude Code writes no closing line to the file and sends the client no notification.